`summarize-channel`, a command in the partner-built Slack plugin (anthropics/knowledge-work-plugins), asks Claude for a concise summary of a Slack channel organized by topic or theme. Four elements should be included:

- An overview of the main topics discussed
- Key decisions or action items mentioned
- Notable announcements or updates
- Active threads and their conclusions (if any)